**Review: an onboarding note for the Claude Code VS Code extension**

A teammate drafted these tips for new developers:

```
1. Open the chat: press Cmd+Shift+P and run the Claude command.
2. Add a file by typing @ and its full name.
3. Turn off claudeCode.attachSelection to stop sending selections.
4. These settings only affect the chat panel.
```

**Tip 1** works for Mac users only and leaves out the command's name. The Command Palette opens with `Cmd+Shift+P` on Mac and `Ctrl+Shift+P` on Windows and Linux, and the command that opens the chat panel is **Claude Code: Open in New Tab**.

**Tip 2** asks for more typing than needed. Part of a name is enough: type `@` and a fragment, then select a match. `@auth`, for instance, matches `auth.js` as well as `AuthService.ts`. The same approach covers folders. The note should also give the mouse route, which is to right-click a file or folder in VS Code's Explorer and select **Claude Code: Add to Chat**.

**Tip 3** is correct but lacks its version condition. The Attach Selection setting, which stops selected text from being sent automatically when turned off, requires Claude Code v2.1.300 or later.

**Tip 4** is wrong. Both `claudeCode.attachSelection` and `claudeCode.attachOpenFile`, the setting for the open file's path, also apply when the Claude Code CLI runs in VS Code's integrated terminal. What belongs to the chat panel alone is a different behavior: only the panel withholds text selected in some excluded or ignored files. The tip should state both points.